**`server_tool_use` and `input_json_delta` in streamed code execution**

In a Claude API request with `"stream": true`, a `server_tool_use` block represents a call to the code execution tool. A `content_block_start` event opens the block and names the sub-tool, for example `bash_code_execution`. The input then follows as partial JSON, carried by `content_block_delta` events whose delta type is `input_json_delta`.

```sse
event: content_block_start
data: {"type": "content_block_start", "index": 1, "content_block": {"type": "server_tool_use", "id": "srvtoolu_xyz789", "name": "bash_code_execution"}}

event: content_block_delta
data: {"type": "content_block_delta", "index": 1, "delta": {"type": "input_json_delta", "partial_json": "{\"command\": \"python analyze.py\"}"}}
```